Daniel, a commercial lawyer, spends his evenings laying two versions of an agreement side by side and hunting for fallback wording. Anthropic's legal team handles that chore with Claude, according to Anthropic's December 2025 article. In its contract redlining workflow, Claude compares document versions in tools like Google Docs and Office 365, highlights the changes, and recommends language from the commercial playbook. Team members also figured out how to have Claude work inside Google Docs, commenting with suggested edits in real time. A reviewer can ask in the document itself, "Hey Claude, do you think this language would meet our needs?" and get immediate feedback. Mark Pike, Associate General Counsel, says the workflow "saves us hours of manual comparison."